**Browser use tool on Amazon Bedrock**

On Amazon Bedrock, the browser use tool (`browser_toolset_20260801`) is available through the Messages API on Claude Fable 5.1, Mythos 5.1, Fable 5, Mythos 5, Opus 5.5, Opus 5, Opus 4.8, Sonnet 5.5, Sonnet 5, and Haiku 5.5. Four models that the Claude API supports for the tool are absent: Claude Fable 5.2, Mythos 5.2, Opus 5.6, and Sonnet 5.6. Amazon Bedrock (bedrock-runtime) is a separately listed platform with a model list of its own.